**Q: Which `ant apply` flag means "update" as opposed to "create"?**

You don't need one. To change a Claude Managed Agents resource that Anthropic's `ant apply` manages, edit its file and run the command again. It finds the existing resource through `claude-lock.json`, where it recorded the ID, and updates what differs.

Say you switch the `model` line in `agents/summarizer.md` from `claude-sonnet-5-6` to `claude-opus-5-6`:

```sh
ant apply --dry-run -v agents/summarizer.md
ant apply agents/summarizer.md
```

The agent gets a new version, and whatever references it, such as a deployment with `agent: ../agents/summarizer.md`, is updated in the same run. Running `ant apply` with no arguments reconciles every file the lock file already tracks.